**We keep getting burned by AI tools quoting old docs or just making things up. What does Guru say its Claude integration does about that?**

Guru addresses that complaint directly in its Claude marketplace listing. The company says Guru's MCP Server connects Anthropic's Claude to your company's "trusted knowledge layer," so that every AI answer is "grounded in verified, permission-aware information—not outdated docs or hallucinations." Two qualities are being claimed there: the information has been verified, and it takes permissions into account. The two problems it is set against are the ones you describe, stale documentation and invented content. This is Guru's own description of its product, and the listing offers no measurements to go with it.